# Troubleshooting: a directory plugin is missing, or won't go away

These entries cover Claude Desktop on 3P with plugins deployed through the system-wide `org-plugins/` directory. Several of them involve `installationPreference`, the field in a plugin's `.claude-plugin/plugin.json` manifest that controls automatic installation.

**Symptom: I edited `installationPreference`, and users see no difference.**
The edit waits for a sync. Claude Desktop syncs at launch and whenever a session starts, so have the user relaunch the app or start a session, then check again.

**Symptom: The plugin is set to `"auto_install"`, but one user no longer has it.**
Ask whether that user uninstalled it. Under `"auto_install"`, Claude Desktop installs the plugin automatically, yet an uninstall by the user is permanent: the plugin stays uninstalled. This is the expected behavior.

**Symptom: A user can't find Uninstall, or a removed plugin came back.**
Check whether the manifest says `"required"`. That value installs the plugin automatically just as `"auto_install"` does, but it hides **Uninstall** and restores a removed copy at the next sync. Of the two automatic values, `"auto_install"` is the one that lets users remove the plugin and keep it removed.

**Symptom: I deleted the plugin's folder from `org-plugins/`, and it is still installed.**
Removing the folder is the correct way to withdraw a plugin, so look at the app version. Claude Desktop 1.46388.1 or later unregisters the user's copy at the next sync, which may not have happened yet. Versions before 1.46388.1 leave the copy installed.